**Q: I manage a small field sales team and mostly care about two things: follow-ups, both late and upcoming, and looking up users. What does Badger Maps give Claude for that?**

Badger Maps (Standard), as listed in the Claude marketplace, has two tools for each of those areas. For follow-ups, the tools are `list_future_followups` and `list_overdue_followups`, which by their names separate upcoming follow-ups from late ones. For users, the tools are `find_user` and `get_user_profile`. Note that "followups" has no hyphen in the tool names. These four belong to a set of 21 tools in the Badger Maps (Standard) listing, and the other 17 cover accounts, routes and check-ins.